A team that builds a property management chatbot runs its infrastructure from a build machine with an aging Terraform install. Before provisioning an Amazon S3 bucket for Claude, the engineer wants to know whether the machine is new enough and how to tell that the run worked.

The file in question sets up customer-owned storage for Enterprise Frontier Safeguards (beta), which keeps a workspace's Sealed Safety Data in a bucket in the team's own AWS account. It comes from the **Create in AWS** step of the Claude Console's **Connect storage** dialog, and it has two version requirements:

- Terraform 1.5 or later
- Version 5 or 6 of the AWS provider

Anything older needs an upgrade first. A successful apply finishes with `Apply complete!` and lists its outputs, which include the bucket's name, its region, and the ARN of the bucket's KMS key.